**Which name appears in the storage log**

Olu manages a logistics firm's Google Cloud project. Several Slack channels have Claude reading shipment files from a bucket, and he wants to know what name to look for in the logs when Claude is the caller.

The answer depends on how the Claude Tag Google Cloud identity connection was set up. If the connection acts as a service account, the Cloud Storage audit log entry shows the caller as that service account. Otherwise it shows the federated identity with the agent's full subject. An agent is Claude's identity in one Slack channel, and its subject starts with this prefix and ends with that agent's ID:

```text
wimse://identity.anthropic.com/org/<your organization ID>/agent/
```

Olu needs Data Access audit logs for Cloud Storage enabled beforehand, because Google keeps them off by default.